The seller's materials for a hotel group forecast a sudden jump in growth after several flat years, and a credit investor wants to see that forecast exactly as the company gave it, with the doubtful parts marked. When projections are included, the datapack-builder skill in the investment-banking plugin of Anthropic's financial-services repository handles this as the Management Case. Claude presents the company's projections as provided in the materials and labels them clearly as "Management Case". It extracts all management assumptions, documents growth rates, margin expansion and capital requirements, and notes key drivers and sensitivities. It also flags any "hockey stick" inflections, meaning sharp upward turns in the forecast, that require skepticism. Conservative adjustments to the numbers belong to a separate scenario, the risk-adjusted Base Case.